It is the 27th, and Claude has gone quiet in Dmitri's busiest GitHub repository. One pull request never got picked up, and another halted midway.

Both cases trace to the repository's monthly spend limit for PR Steward, the Claude Code feature that works on pull requests. Dmitri can ask an Owner of his Claude organization to raise the limit, or he can wait for the first of the month (UTC).

The follow-up step differs by comment. After `PR Steward hasn't started: this repository has reached its monthly spend limit`, he comments `@claude steward` once the limit is raised or the month has turned. After `PR Steward is paused on this pull request: this repository has reached its monthly spend limit`, he pushes to the pull request or comments on it.